**I've used a few Claude plugins already and like to know the tool names. Which ones does Versine have for paying people and asking them to pay me?**

The Versine plugin for Claude, which handles sending, requesting and splitting money with friends, lists these tools for paying and requesting:

- `settle_up`
- `settle_up_group`
- `ask_to_settle`
- `ask_to_settle_group`
- `cancel_request`
- `get_request_approval`

Both `settle_up` and `ask_to_settle` come with a matching tool whose name ends in `_group`. The remaining two, `cancel_request` and `get_request_approval`, carry "request" in their names. Whichever tool Claude uses, Versine's listing on the Claude marketplace says that nothing leaves your account until you review it and approve it with your passkey in the Versine app.